Preferences that survive a browser restart in Claude in Chrome rely on the `storage` permission, while keeping local data beyond Chrome's usual extension limits relies on `unlimitedStorage`. Showing Claude at the side of the browser needs `sidePanel`. Identifying the extension to Anthropic's servers, for understanding usage and troubleshooting, needs `declarativeNetRequestWithHostAccess`. Integration with Claude Code or Claude Desktop on the same computer, which takes effect once Anthropic enables that capability, is the reason for `nativeMessaging`. Each is required to install and use the extension.